**`InputRequiredResult.inputRequests` and `inputResponses` in MCP elicitation**

`InputRequiredResult.inputRequests` and `inputResponses` carry the two halves of an elicitation in the Model Context Protocol (MCP), specification version 2026-07-28. Elicitation is how a server asks the user for more information through the client. The server places its `elicitation/create` input request inside `InputRequiredResult.inputRequests`. The client sends its result back inside `inputResponses` when it retries the original request. Form mode, which collects structured data through the client, uses this pair, and URL mode, which sends the user to an external URL, uses it too.